Giving all staff access to agentic AI tools, Claude among them, "allowed people to adopt the same tooling that developers were using," in the words of Michael Lepa, Head of Technology Ecosystem and Innovation. Colleagues get help from AI champions in discovering uses and building skills. The company that made these tools available to every employee is the trading firm Optiver.